A tool given to the beta tool runner in the Anthropic Go SDK for the Claude API needs a second entry before eager input streaming can be set on it. The developer takes the tool's `Name()`, `Description()` and `InputSchema()` and places them in an additional definition in `params.Tools`, part of the `BetaMessageNewParams` handed to `client.Beta.Messages.NewToolRunnerStreaming`. This additional definition is a `BetaToolParam`, and the field set on it is `EagerInputStreaming`.